**Trading round trips for single calls**

More round trips in exchange for never receiving several browser calls at once: the Claude API offers that trade to applications that can execute only one action before replying. By default, the browser use tool (`browser_toolset_20260801`) may deliver a batch, such as `left_click`, `type` and `key` in one turn. Limiting turns to at most one member call is done in the request's `tool_choice`, by setting `disable_parallel_tool_use` to `true`.